**Q: "Open world" versus "closed" sounds pretty abstract to me. My MCP server has one tool that searches the web and one that stores memories. Which is which?**

Your two tools match the example that the Model Context Protocol (MCP) specification, version 2026-07-28, uses for the `openWorldHint` tool annotation: the world of a web search tool is open, whereas that of a memory tool is not.

The web search tool may interact with external entities, so `openWorldHint: true` fits it. That is also the default, so omitting the property describes it the same way. The memory tool has a closed domain of interaction, so give it `openWorldHint: false` in its `annotations` field; otherwise the default would describe it as open-world. Both values are hints within `ToolAnnotations` and do not guarantee how either tool behaves.